**Updated `system` and `tools`: new conversations, with a safety exception**

The updated `system` and `tools` from an application release are meant for new Claude API conversations. On models with preserved thinking, running conversations keep their existing values. An exception covers releases that remove a tool or change an instruction for safety, which should apply to running conversations as well. Apply them by appending: a `tool_removal` block for the tool, or a `role: "system"` message for the instruction. The `tool_removal` block travels in a system message and needs the beta header for your case.